Tomás writes a gardening blog and has to pick next month's topics. He wants to know which phrases people actually search for, how hard they are to rank for, and what related articles might be worth writing. Keyword research in the Ubersuggest plugin for Claude covers this. According to its marketplace listing, it provides search volume, CPC (cost per click), SEO difficulty and paid difficulty, related keyword suggestions, Google autocomplete ideas, search intent and content ideas. The plugin's tools include `keyword_metrics`, `keyword_overview`, `keyword_suggestions`, `google_suggestions` and `content_ideas`. After connecting his Ubersuggest account, Tomás can ask in plain language about a phrase such as "balcony tomatoes" and request its volume, difficulty and related ideas. The data he can access follows his Ubersuggest plan limits.